**Q: We'd rather not open a public URL for Zoom to call, and we want events fast. Is there an option for that in the Zoom plugin's guidance?**

Use server-side WebSockets. The partner-built Zoom plugin for Claude, in its guide "Retrieve Meeting Details and Subscribe to Events", lists this as Pattern 2 and recommends it for low-latency events with no exposed endpoint. The skill chain is `zoom-rest-api` → `zoom-websockets`: meeting details come from the REST API skill, and the event side comes from the WebSockets skill. One condition from the same guide applies: WebSocket subscriptions are account-level, so your handler has to filter events by meeting ID.